An immunologist reviewing a colleague's single-cell workflow asks how many genes survive before the joint model is trained, and where the original counts end up. The colleague used `analyze_multiome` from the MultiVI reference in the scvi-tools skill of the bio-research plugin, a pipeline for paired RNA and ATAC data. Its RNA preprocessing first filters genes with a three-cell minimum and stores the counts in a layer:

```python
sc.pp.filter_genes(adata_rna, min_cells=3)
adata_rna.layers["counts"] = adata_rna.X.copy()
```

Next it selects highly variable genes (HVGs). Their number comes from the `n_top_genes` parameter, which defaults to 4,000. The data is then cut down to those genes:

```python
adata_rna = adata_rna[:, adata_rna.var['highly_variable']].copy()
```

The `counts` layer is the one later passed to MultiVI as `rna_layer="counts"`.